One stuck test case froze an entire eval of a Claude-powered spreadsheet-formula helper, and the developer's retry loop, a fixed one-second sleep, did little for the rest. She is now listing the protections her script lacks.

Before writing them herself, she can copy `shared/evals/report/runner-scaffold.mjs` from the Claude API skill, which has five safeguards built in:

- jittered backoff for retries
- a wall-clock ceiling per case, which bounds a case like the one that hung
- an assertion on the served model
- a failure sidecar, a separate file for failures
- a harness-integrity gate, which detects changes to the runner and the other files it digests

The gate makes the first run exit with code 2 until she personally runs the script once with `--approve-harness`. Her remaining work is filling in `loadCases`, `runCase` and `gradeCase`, then running the file with `node` or `bun`.